Four admins share the Claude Console organization behind a car-wash loyalty app, and none remembers who paused event recording in March or who restored it. The developer has been searching old chat threads to reconstruct the dates.

The answer is already stored. Whenever the Compliance API is turned off, or back on, in Claude Console, the change is recorded in the Activity Feed (the Compliance API's event record) as this activity:

```
org_compliance_api_settings_updated
```

These entries show who changed the setting and when. The disable is captured too, as an exception to the rule that other activity isn't recorded while the Compliance API is off. To find the March changes, the developer reads the Activity Feed with a Console Admin API key carrying `read:compliance_activities` and looks for that activity.